Keeping Claude's inference inside the United States on Microsoft Foundry is a deployment choice, not a request parameter. Setting `inference_geo: "us"`, the way US-only inference is requested on the first-party Claude API, has no application to Claude in Microsoft Foundry. For a Foundry deployment that is hosted on Azure, the option that provides US-bound inference is the US Data Zone Standard deployment type.